A user of a team standup bot has just re-authorized the Slack integration, and the backend now holds a fresh access token and refresh token. The developer needs the agent to use them in place of the old pair.

In Claude Managed Agents (beta), that login is an `mcp_oauth` credential, an OAuth token for an MCP server, stored in the user's vault of credentials. Secret values can be updated, so rotation is one call in the Python SDK:

```python
client.beta.vaults.credentials.update(
    credential.id,
    vault_id=vault.id,
    auth={
        "type": "mcp_oauth",
        "access_token": "xoxp-new-...",
        "expires_at": "2099-12-31T23:59:59Z",
        "refresh": {"refresh_token": "xoxe-1-new-..."},
    },
)
```

The credential ID comes first and `vault_id` names the vault that holds it. The new refresh token goes inside the nested `refresh` object. Running sessions pick up the rotation without a restart, because credentials are re-resolved periodically.